**Do I need to replay every tool block in a follow-up Skills message?**

*I believed I had to resend all the code execution blocks from the previous Claude response for a follow-up question to work with Agent Skills. True?*

For an ordinary next turn, the text is enough. The execution state travels with the container ID, which you send as `"id": response1.container.id` in the Messages API `container` parameter alongside your Skills. The assistant turn can be built from text blocks alone, as in this Python example:

```python
messages = [
    {"role": "user", "content": "Create a sample sales dataset and analyze it"},
    {
        "role": "assistant",
        "content": "\n".join(
            block.text for block in response1.content if block.type == "text"
        ),
    },
    {"role": "user", "content": "What was the total revenue?"},
]
```

Resuming after a `pause_turn` stop reason is different: there you pass the response back as-is.